**A new workspace isn't exempt from the storage delay**

Even a workspace created moments ago might send its encrypted prompts, responses, and model reasoning, known as Sealed Safety Data, to Anthropic-managed storage at first. Under the Enterprise Frontier Safeguards beta on Claude Platform, this can happen until your bucket selection takes effect. Only an existing **Legacy ZDR** (Zero Data Retention) workspace receiving its first bucket is an exception. Keep traffic to test requests without sensitive data, look for the first new object under `slab/` or `safeguards-data/slab/` in the bucket, and wait 10 more minutes from that point.